**Does it really matter for cost which model people's chats open with? Can I choose that as an admin on Claude Enterprise?**

It matters, and you can choose it. The **Default model** setting in Claude Enterprise determines the model that new conversations start on. You can set it for your whole organization or for a custom role, so different roles can begin on different models.

Model choice has a direct effect on spend, and the default shapes what most members run day to day, which is why the setting deserves attention when you review costs. It governs the starting point of a conversation. To decide which models are available to members at all, use the separate **Model access** setting, which can also be set for the organization or for a custom role.